The process-letter skill, part of the Investment Banking plugin in Anthropic's anthropics/financial-services repository, lists six trigger phrases in its description: "process letter", "bid instructions", "IOI letter", "bid procedures", "final round letter" and "management meeting invite". IOI stands for indication of interest. The same plugin also provides a command described as "Bid instructions and process correspondence":

```
/process-letter [deal]
```